**Q: So a patient comes in, gets blood drawn, has an ECG and receives a couple of IV pushes. I figured Anthropic's procedure-coding skill rolls all that into the visit code. Doesn't it?**

No. The procedure-coding skill in anthropics/healthcare treats these as ancillary services that ride alongside the visit, and they are billed separately. A blood draw for any lab is a separately billable venipuncture. Each lab test that was ordered and has a result in the note bills its own code. An ECG or pulse-ox performed in the visit is also its own code. For an injection, infusion or IV push administered during the visit, the skill codes the administration plus an add-on for each additional sequential push or hour. Two sequential pushes would thus mean the administration code and one add-on.